# Pre-Release Checklist: Thinking Settings That Return a 400 (Claude API, Java)

Run through these items for each model a Java service calls. Thinking is Claude's reasoning ahead of its reply, and effort is the level set in `OutputConfig`.

**1. Search for `budgetTokens`.** A fixed budget from `ThinkingConfigEnabled.builder().budgetTokens(N)` fails with a 400 on Sonnet 5+, Opus 4.7+ and Fable / Mythos 5/5.1/5.2. Replace it on those routes with `ThinkingConfigAdaptive`, which lets Claude decide how much to think.

**2. Validate budgets that stay.** Models older than the 4.6 generation still use `.thinking(ThinkingConfigEnabled.builder().budgetTokens(N).build())`. Confirm two bounds: N is 1024 or more, and N is strictly less than `maxTokens`. With `maxTokens(2048L)`, a budget of 2048 breaks the second rule and a budget of 1000 breaks the first.

**3. Search for `ThinkingConfigDisabled`.** Delete it from any request bound for Claude Opus 5.6, Claude Sonnet 5.6 or Claude Opus 5.5. Thinking is always on for these three models. No effort level makes the disabled config acceptable, and a thinking budget draws the same 400.

**4. On Claude Opus 5, read the effort next to it.** This model does accept `ThinkingConfigDisabled`, provided effort is `HIGH` or lower. Combined with `XHIGH` or `MAX`, it returns a 400.

**5. Look for effort in the right place.** It is never set directly on `MessageCreateParams.Builder`, which has no `.effort()` method. The value to audit appears inside `com.anthropic.models.messages.OutputConfig`:

```java
.outputConfig(OutputConfig.builder()
    .effort(OutputConfig.Effort.HIGH)  // or LOW, MEDIUM, XHIGH, MAX
    .build())
```